Without flags, `ant auth print-credentials` (from `ant`, the Claude API CLI) dumps the whole credentials JSON. That output is not a token, and placing it in an `Authorization` header leads to an empty response or an HTTP/2 protocol error. For headers, always add `--access-token`.

```sh
# wrong: full credentials JSON
-H "Authorization: Bearer $(ant auth print-credentials)"
# right: bare token
-H "Authorization: Bearer $(ant auth print-credentials --access-token)"
```